Putting construction line items on an XactRestore estimate, changing them and archiving them are handled by `AddConstructionLineItemsToEstimate`, `UpdateConstructionEstimateLineItems` and `ArchiveConstructionEstimateLineItems`. For finding line items, Claude has `SearchConstructionLineItemsCatalog` and `SearchConstructionLineItemsInGroup`. Pricing comes from `GetConstructionLineItemPricing`, and available activities come from `GetConstructionLineItemAvailableActivities`. These seven line item tools are part of the Verisk XactRestore plugin, which connects Claude to Verisk's XactRestore.